A gym-membership portal in PHP has a checklist item before its SDK upgrade: review every place that asks which Claude models exist. Searching only for the word "betas" would catch half of the risk.

In the PHP SDK for Claude API version `2026-10-21`, `$client->models->list()` and `$client->models->retrieve()` no longer take `betas`, which has two effects.

First, a named `betas:` argument throws `Error: Unknown named parameter $betas`. Send beta headers through the beta namespace, whose methods return `BetaModelInfo` instead of `ModelInfo`:

```php
// Before
$page = $client->models->list(betas: [$beta]);

// After
$page = $client->beta->models->list(betas: [$beta]);
```

Second, calls that pass arguments by position need recounting. In both methods, `workspaceID` and `requestOptions` each move up one place. The `betas` property is also gone from `Anthropic\Models\ModelRetrieveParams` and `Anthropic\Models\ModelListParams`.